**Delete a Message Batch (Claude API)**

Delete a Message Batch is the Claude API endpoint that deletes a Message Batch, meaning a batch of Message creation requests. It is called with the `DELETE` method on `/v1/messages/batches/{message_batch_id}`, where `{message_batch_id}` identifies the batch to delete. The path is identical to that of Retrieve a Message Batch, and the HTTP method is what distinguishes the two: `GET` retrieves, `DELETE` deletes.

```
DELETE /v1/messages/batches/{message_batch_id}
```